On the second of two Docker Compose machines at a craft brewery, a developer spots an expired server certificate and reaches for the renewal command. Both machines run the same Claude Enterprise MCP tunnel, which links Claude to the brewery's batch records.

Where renewal happens depends on how the tunnel was installed. If the tunnel's setup component issues the certificate, renewal runs in the cluster or, on Docker Compose, on the first host. If the brewery issues its own certificate, it skips those steps and renews its server certificate itself.

This machine is an added host that copies its certificate from the first host, so the developer must not renew here. The right order is to renew on the first host, if that certificate is also due, and then copy the new certificate to the added host.